**Errata for a workshop handout on the Claude API (corrections issued September 2025)**

Our handout was printed in June 2025. Four passages need correcting before the next session.

**Page 2, model list.** The handout offers Claude 2.1 as a fallback for the first exercise. Strike it. Anthropic retired Claude 2.0, Claude 2.1, and Claude Sonnet 3 on July 21, 2025, and all requests to them returned an error from then on.

**Page 5, sampling exercise.** Participants are told to set `temperature` and `top_p` in the same request. Anyone using Claude Opus 4.1 must choose one, because that model allowed `temperature` or `top_p` but not both. Claude Opus 4.1 is missing from the handout because it launched on August 5, 2025. It was an incremental update to Claude Opus 4 that brought enhanced capabilities and performance improvements.

**Page 8, code execution.** The text describes the code execution tool as Python-only. That was true of the original tool. Version 2, launched in beta on September 2, 2025, replaced it with Bash command execution and direct file manipulation. Writing code in languages other than Python was among the new capabilities, so the sentence "convert your task to Python first" should be removed for v2.

**Page 11, web content.** The exercise has participants paste an article into the prompt by hand. Add a note that the web fetch tool launched in beta on September 10, 2025. It retrieved the full content of specified webpages and PDF documents.

Presenters should state aloud that both September tools, code execution v2 and web fetch, were released as betas.